Priya maintains an internal chatbot at a logistics firm and has used the Model Context Protocol (MCP) for months. She wants to read the exact wording of the standard and see how one of the SDKs is written, but she keeps landing in the wrong place on GitHub. MCP is an open source project that welcomes community contributions, and its material is split across repositories. The specification, the docs and the Specification Enhancement Proposals (SEPs), which are the route for protocol changes, all live in the specification repository at github.com/modelcontextprotocol/modelcontextprotocol. Each SDK and tool has a separate repository inside the `modelcontextprotocol` GitHub organization at github.com/modelcontextprotocol. Priya opens the specification repository for the wording and the SDK's own repository for the code. She does not need a change ready in order to get involved.